Someone reviewing organization-wide spend may wonder whether agent sessions must be added on separately. For Claude Managed Agents (beta) they need not be, because session usage already counts toward the organization's totals in the Claude Console. Those totals appear in two places: `platform.claude.com/spending/api-usage`, which is the **Usage** page, and `platform.claude.com/spending/cost`, which is the **Cost** page.